Enterprise-managed authorization, Claude's feature for provisioning Model Context Protocol (MCP) connectors through an identity provider, was generally available as of an Anthropic update dated August 24, 2026. The update added support for Datadog, Notion, and Slack, and listed Exa, Miro, and Zoom as coming soon. These were in addition to existing support for Asana, Atlassian, Canva, Figma, Granola, Linear, and Supabase.